A helpdesk product's developer has listed the company's ticketing MCP server on an agent. She wants the agent to use the ticket tools while keeping the standard agent toolset it already has.

Claude Managed Agents gives an agent a server's tools through an `mcp_toolset` entry in `tools`. Its `mcp_server_name` matches the `name` declared in `mcp_servers`, and it can sit alongside the `agent_toolset_20260401` toolset. In the Python SDK:

```python
agent = client.beta.agents.create(
    name="MCP Agent",
    model="claude-opus-5-6",
    mcp_servers=[
        {"type": "url", "name": "my-tools", "url": "https://my-mcp-server.example.com/sse"},
    ],
    tools=[
        {
            "type": "agent_toolset_20260401",
            "default_config": {"enabled": True, "permission_policy": {"type": "auto"}},
            "configs": [
                {"name": "web_fetch", "enabled": False},
                {"name": "web_search", "enabled": False},
            ],
        },
        {"type": "mcp_toolset", "mcp_server_name": "my-tools"},
    ],
)
```

The string `my-tools` appears twice, once naming the server and once linking the toolset to it.